**How to make company-wide prototyping systemic, following "The Claude Code guide for startups"**

"The Claude Code guide for startups" (August 20, 2026) reported that in the startups it interviewed, anyone could take an idea from 0 to 1, meaning to a working prototype, while marketers still concentrated on marketing and developers on developing. The most effective companies, it found, supported those contributions with mechanisms instead of relying on chance. It describes three.

1. **Create connections.** Give people Claude Code and the tools they need. Crosby did not bring its lawyers to Claude Code. It brought Claude Code to them by connecting it to the tools and operating systems they worked in every day. Ryan Daniels, Crosby's co-founder and CEO, said the lawyers "have the best product insights, because they are the users."

2. **Run standup showcases.** Provide a route by which prototypes can be prioritized. Clay holds quarterly reviews where prototypes are considered and can enter the formal roadmap. That route is how a member of Clay's go-to-market team built an autonomous agent that visits websites, fills out lead-capture forms, times the response, rates the experience and generates a performance report. Omni keeps a dedicated Slack channel for Claude-generated prototypes, with contributions from everyone, senior technical staff included. Omni also practices the corollary "everyone talks with customers," and co-founder and CTO Chris Merrick said it deliberately puts engineers in front of customers because that closes the feedback loop faster.

3. **Share skills.** Skills are reusable instruction files that encode a team's standards and context. The guide says they help prototypes from many hands fit into a cohesive product, and help new developers and non-technical employees get onboarded quickly.